To list an MCP (Model Context Protocol) server for remote use and for package installation at once, a publisher writes two separate arrays at the top level of `server.json` for the MCP Registry (currently in preview). One array describes the hosted endpoint by transport and URL. The other describes the package by registry type, identifier, version and transport. Neither is nested in the other, and their names are `remotes` and `packages`:

```json
"remotes": [{"type": "streamable-http", "url": "https://email.example.com/mcp"}],
"packages": [{"registryType": "npm", "identifier": "@example/email-integration-mcp", "version": "1.0.0", "transport": {"type": "stdio"}}]
```